**desk_agent's loop rules**

`desk_agent`, the auto-claims eval behind the Claude Cookbooks latency cookbook, sets rules for the agent loop that drives it. An attempt gets `TURN_CAP` (16) model calls, and `TURN_CAP_MESSAGE` goes on every tool result of the last turn before the cap. In a turn with a call to a recorder, the tool that finishes a task, the first recorder call is the answer. A turn with text and no tool call gets `NUDGE_MESSAGE` once, and a second such turn ends the attempt with no answer. The latency notebook also counts as wrong a reply that is refused or cut off at `max_tokens`.